**Q: I'm new to tool use in the Claude API. Beyond describing what my tool does, can I control how it behaves?**

Yes. Entries in a request's `tools` array, your own user-defined tools included, accept optional properties covering loading, who may call the tool, and input validation. There are six:

- `cache_control` sets a prompt-cache breakpoint at the tool definition.
- `strict` makes tool names and inputs follow your definitions.
- `defer_loading` loads the tool on demand through tool search.
- `allowed_callers` restricts which callers can call the tool.
- `input_examples` shows Claude example input objects.
- `eager_input_streaming` turns on fine-grained input streaming.

Support differs by tool, so check each property before using it. For instance, `eager_input_streaming` works on user-defined tools only, server tools don't support `input_examples`, and the wait tool accepts only `cache_control`.